The agent's own model decides whether its client can ever read advisor guidance in Claude Managed Agents (beta). On Claude Sonnet 5.5 and later, Claude Opus 5 and later, Claude Mythos 5.1 or 5.2, and Claude Fable 5.1 or 5.2, the answer is no: these agents can pair only with redacted advisors, whose advice the agent reads server-side. An agent on `claude-opus-4-8` or below has another option. It may use `claude-opus-4-8`, a plaintext advisor, whose advice arrives as readable text.